End-to-end quality, and not the authoring of every skill, is the job of the central agent team in a setup where many teams contribute to one agent. That definition of the role is the reason given for holding the team to a small size. Both the advice and its reasoning appear in CONTRIBUTING-skills.md, a template that ships in the anthropics/single-agent-loop-kit repository and that assigns each individual skill to a domain team.